**Q: With Claude's advisor tool, what should my agent do when the advice clashes with what it has found itself?**

Anthropic's suggested advice-handling prompt for the beta advisor tool (`advisor_20260301`) covers this. It tells the executor, the faster model receiving guidance, to take the stronger model's advice seriously, and to adapt when a recommended step fails in practice or primary-source evidence, such as a file's contents, contradicts a specific claim. A passing self-test doesn't count as a rebuttal, since it suggests the test isn't checking what the advice is about.

If already retrieved data points elsewhere, the executor is told not to switch silently but to raise the conflict in one more call:

```text
I found X, you suggest Y, which constraint breaks the tie?
```

The advisor may have underweighted that evidence, and reconciling costs less than pursuing the wrong branch.